**Briefing: the Pyvar Credit Risk plugin**

Pyvar Credit Risk is a plugin in the Claude plugin marketplace on claude.com, where it is offered through an "Add to Claude" button. Its listing sums up the contents in one line: "55 functions: PD/LGD/EAD, IRB/SA, XVA full suite, IFRS 9 ECL, CDS, SA-CCR, scoring".

Those abbreviations are standard credit-risk vocabulary. PD, LGD and EAD stand for probability of default, loss given default and exposure at default. IRB and SA are the internal ratings-based and standardised approaches to capital. XVA is the family of valuation adjustments, ECL is expected credit loss under the IFRS 9 accounting standard, CDS means credit default swap, and SA-CCR is the standardised approach for counterparty credit risk.

Under "What's included", the listing shows a skill named `pyvar-credit-risk`. According to its description, the skill runs pyvar's 55 credit-risk functions on the live pyvar.com API.

The skill's description names these function areas:

- expected loss
- PD/LGD/EAD
- credit VaR (value at risk), by both Vasicek and Monte Carlo methods
- IRB and standardised capital
- SA-CCR
- XVA, with CVA, DVA and FVA (credit, debit and funding valuation adjustments) named individually
- CDS pricing

That description ends in an ellipsis after CDS pricing, so these seven items are a partial list of what the 55 functions cover. IFRS 9 ECL and scoring are named in the plugin's one-line summary and do not appear in the visible part of the skill's description.